# Troubleshooting: the Claude Holiday 2026 promotion doesn't seem to apply

Between December 21, 2026 at 11am PT and January 3, 2027 at 4pm PT, eligible Claude usage counts half as much toward plan limits. These are the causes to check when it appears not to.

**Symptom: nothing changed on my account.**
Check the plan type. Free plans and usage-based Enterprise plans are excluded, as are HIPAA-enabled Enterprise organizations and Enterprise plans for government agencies, public schools and public universities. Accounts flagged for possible abuse may be left out too. Contact Support if you think your exclusion is a mistake.

**Symptom: my API or cloud usage is unchanged.**
That is expected. The offer works wherever a plan's limits apply, which includes Claude Code and Claude on web, desktop and mobile. The API, usage credits and other credits are outside it. So is Claude or Claude Code accessed through Amazon Bedrock, Claude Platform on AWS, Google Cloud or Microsoft Foundry.

**Symptom: Fable still draws on my usage credits.**
On Pro, and on standard seats of Team and seat-based Enterprise plans, Fable continues to run on usage credits, and the offer doesn't cover those. Fable use counts half only on Max, Ultra and premium seats of Team and seat-based Enterprise plans.

**Symptom: I hit a limit and wasn't offered my reset.**
The promotion includes one limit reset for plans started, and seats added, before December 21, 2026 at 10am PT. If usage credits are turned on, Claude may not offer it when you reach a limit. Go to Settings > Usage on web, desktop or mobile and use it there by December 24, 2026 at 11:59pm PT.